A developer at an electronic health records vendor likes having Claude inside his code editor. He reasons that the editor runs on his own laptop, so pasting in a patient record to reproduce a bug must be as safe as doing it at the command line. His Claude Enterprise organization has the HIPAA configuration applied.

The reasoning fails. The Claude Code extensions for VS Code and JetBrains are available, and their sessions do get the HIPAA configuration, but they are not covered under Anthropic's Business Associate Agreement (BAA). The extensions run on a member's computer, yet Claude Code (local mode) includes only the terminal and the Code tab of Claude Desktop. He can keep using the extension without protected health information (PHI). For the patient record, he should move to the Code tab, or to the terminal signed in with his Claude Enterprise account and connected directly to Anthropic.